**Quick check on the Zoom plugin's iOS pattern: the common handler serializes the event to JSON before passing it to the app, right?**

Right. In the iOS JS bridge example from the partner-built Zoom plugin in Anthropic's knowledge-work-plugins repository, `commonHandler` is set on `window.zoomCampaignSdk.native` alongside `exitHandler`. Its `handle` function receives an event `e`, converts the whole event with `JSON.stringify`, and posts the resulting string to the native message handler called `commonMessageHandler`:

```js
commonHandler: { handle: function(e) { window.webkit.messageHandlers.commonMessageHandler.postMessage(JSON.stringify(e)); } }
```

That differs from `exitHandler`, which posts a fixed string, `'close_web_vc'`, to a separate handler named `zoomLiveSDKMessageHandler`.